**Does the host allowlist restrict the built-in browser too?**

It does under two conditions. In Claude Desktop on 3P (third-party deployments), `allowedEgressHosts` limits the built-in browser when the list is empty, or when it holds any plain entry other than `*`. A plain entry for `*.corp.com`, for example, is enough to limit it. A list whose only plain entry is `*` meets neither condition.

The entry `{"host": "*", "tools": ["WebFetch"]}` is a limited entry, not a plain one: it opens public pages to web fetch alone. Before version 19.28495.0 the key is named `coworkEgressAllowedHosts`, and later versions read both names.